To log what Claude Opus 5.6 concluded from a tool result, call `client.messages.create` in the Anthropic Python SDK with `model="claude-opus-5-6"`, `max_tokens=16000`, `thinking={"type": "adaptive", "display": "summarized"}`, your `tools`, and `messages` holding the user question, the assistant's `tool_use` block, and a user `tool_result` with the matching `tool_use_id`. Then branch on the returned `response`:

```python
for block in response.content:
    match block.type:
        case "thinking" if block.thinking:
            print(block.thinking)
        case "tool_use":
            print(block.name)
        case "text":
            print(block.text)
```

The first branch prints interleaved thinking, Claude's reasoning between tool calls.